# Worked example: from a `Blocked` test to a temporary fallback

An administrator whose organization manages Claude Desktop through the Enterprise Admin Console wants to know whether the company's LLM gateway passes along the provider's review of Auto mode actions. **Server-side Auto mode checks** is on, and the built-in safety check hasn't ended yet.

**First test.** She runs a Code session in **Auto** mode, and the turn completes. In the exported diagnostic report, `cli-diagnostics-log.txt` has one `cli_api_auto_mode_server_check` line, `requested`. A finished turn with only that line means that no action received a verdict, the provider's decision on an action. She reads the gateway's logs for the requests that asked for the review. Had she found a `500` or `502`, she would have treated it like `beta_rejected` and worked out whether the gateway or the provider refused. The logs show no errors, so she starts a new session and asks Claude to fetch a web page, an action that Auto mode reviews.

**Second test.** The log again stops at `requested`, but now the action shows as `Blocked`. Two causes fit: unreadable verdicts, or a response that ended before they came. No `cli_stream_failed` lines appear, so she leaves streaming and timeouts aside and follows the `server_unrecognized_result` steps: turn the setting off for now, then compare the gateway's response to the client with the requirements.

**Fallback.** In **Organization settings**, she opens **Connection** under **Desktop 3P**, turns the switch off, and clicks **Save changes**. (A switch showing off is stored as off only when its row shows **Reset to default**; otherwise it needs turning on, then off.) After users quit and reopen the app, Claude Code's built-in safety check reviews Auto mode's actions, and shell commands in **Manual** mode go without their review. She schedules the gateway fix ahead of February 16, 2027, when the built-in check ends for every organization.